**Weather and time lookups in one turn: is that something I switch on?**

I'm new to tool use on the Claude API. My app defines `get_weather` and `get_time`, and I can't find a setting that lets Claude request both in the same reply.

**Answer:** There's nothing to enable. Claude 4 and later models issue parallel tool calls by default whenever a request benefits from more than one tool. "Parallel" here means that a single assistant turn holds several `tool_use` blocks, so a question about the weather and the time in two cities can come back as multiple calls at once. If you see this less often than you'd like, prompting is the lever: targeted wording makes parallel calls more likely on all Claude models.